**Is there a way to tell Claude how much total output it has for a long task, so it doesn't quit early? I thought a budget would reset every request.**

Use a task budget in the Messages API. `task_budget.total`, placed inside `output_config`, gives Claude its cumulative output budget across all turns and all compactions, not a per-request figure. Knowing the total lets Claude pace its work instead of giving up early.

The Claude Cookbook's Python agentic search harness sets it for `claude-sonnet-5-5` like this:

```python
OUTPUT_CONFIG = {
    "effort": "max",
    "task_budget": {"type": "tokens", "total": 3_000_000},
}
```

Task budgets are in beta, so the request includes `"task-budgets-2026-03-13"` in `betas`. A compaction is the server-side summary that replaces older history in a long conversation, and the budget spans those summaries too.